`mcp_servers` and `tools` are the two request fields to edit when Claude Opus 5.6 rejects an MCP connector server name and the fix is for new conversations. Rename the server in both. The spellings differ by SDK language: `mcp_servers` is `mcpServers` in Java and PHP, `McpServers` in C#, and `MCPServers` in Go, while `tools` is `Tools` in C# and Go.